**Worked example: reading the limits in Anthropic's Python orchestration mode**

Anthropic's orchestration mode example for the Claude API is one Python file in which a main agent hands subtasks to parallel subagents through a Workflow tool. These constants bound the run:

```python
MODEL = "claude-opus-5-6"
EFFORT = "xhigh"

REQUEST_TIMEOUT_SECONDS = 600
BASH_TIMEOUT_SECONDS = 60
TOOL_RESULT_MAX_CHARS = 8000
MAX_CONCURRENT = 10
DOC_TEST_MODE = bool(os.environ.get("DOC_TEST_MODE"))
MAX_TOTAL_SUBTASKS = 2 if DOC_TEST_MODE else 200
MAX_SUBAGENT_TURNS = 1 if DOC_TEST_MODE else 15
MAX_MAIN_TURNS = 1 if DOC_TEST_MODE else 30
```

Suppose a Workflow call arrives with 40 subtasks. Forty is under the 200 that `MAX_TOTAL_SUBTASKS` allows in a single Workflow call, so the whole list can be queued. `MAX_CONCURRENT` then permits at most 10 subagents to run simultaneously. Two separate caps exist so that the model can lay out a long backlog without starting all of it at once. The PHP port runs sequentially and disregards `MAX_CONCURRENT`.

Each of those subagents gets up to 15 turns, and the main loop gets up to 30. The timeout for a request is 600 seconds, the timeout for bash is 60 seconds, and `TOOL_RESULT_MAX_CHARS` is 8000. The model is `claude-opus-5-6` at `xhigh` effort.

Forty subtasks means many separate subagent conversations arising from one user request, which is how fan-out multiplies token usage. That cost is the reason to save the mode for tasks that warrant it.

Setting the `DOC_TEST_MODE` environment variable changes the picture: both loops shrink to one turn and the subtask cap falls to 2. It exists so an automated docs harness can check quickly that the file compiles and completes. Leave it unset for a real run.